Files being deleted after a failed restore was a bug that release 0.3.331 of the Claude Agent SDK for TypeScript fixed. That release also made the same call respect managed settings: where they contain `fileCheckpointingEnabled: false`, a request to rewind is refused. The call affected by both the fix and the refusal is `rewindFiles()`.